**How do I tell in Java whether a Claude Files API file has an expiry?**

*I was about to null-check the expiry field on the metadata. Is that the right test?*

Test the `Optional` instead. In the Anthropic Java SDK, `expiresAt()` on `FileMetadata`, the object an upload returns, gives you an `Optional`. For a file with no expiry, that `Optional` is empty. A file gets an expiry when you set `expiresInSeconds` at upload:

```java
FileMetadata temporary = client.files().upload(
    FileUploadParams.builder()
        .file(Paths.get("/path/to/doc.pdf"))
        .expiresInSeconds(86400L)
        .build());
System.out.println(temporary.id() + " " + temporary.expiresAt()); // an Optional
```

Make these calls through `client.files()` with no beta header, which needs Java SDK 2.56.0 or later.